**I've inherited a site that already has breakpoints at 768px and 1024px, yet things still overflow. Where do I start improving it?**

Start by auditing those breakpoints so that they match what the content needs rather than generic device widths. That is the advice in Anthropic's article "Build responsive web layouts" (October 10, 2025), which notes that many layouts use the standard 768px and 1024px but actually need adjustments at other widths, where specific content wraps or overflows.

For a codebase with multiple stylesheets, the article says Claude Code can audit responsive patterns systematically. It suggests asking it to "find rigid layouts and suggest flexible alternatives", which has it examine grid configurations, fixed-width containers and inflexible flexbox patterns across the project.